**Pull request description: send each reseller customer's profile ID from the API wrapper**

*What changes.* Our Python SDK wrapper for the Claude API now reads the customer's user profile ID from our own customer record and passes it on every call:

```python
message = client.messages.create(
    model="claude-opus-5-6",
    max_tokens=1024,
    messages=[{"role": "user", "content": "Hello, Claude"}],
    user_profile_id=profile_id,
)
```

These profiles have `access_type` set to `passthrough`, because the customers are companies that buy API access from us.

*Why it lives in the wrapper.* A conversation needs the same `passthrough` ID on all of its requests. If one turn omits the ID or uses another, the API can discard the thinking blocks from earlier turns, the same treatment it gives blocks that came from a different account. The reply is then produced without that reasoning.

*Token counting is included.* The wrapper sends the `anthropic-user-profile-id` header on token counting requests as well. A count made without the ID, for a conversation that otherwise carries it, can exclude the earlier thinking blocks.

*Message threads.* A request that continues a message thread across such a switch gets a `404`. The SDK thread helper responds by replaying the conversation in a new thread.

*What reviewers should expect at deploy time.* Conversations open today began with no ID, so their next request is itself a switch. For them we anticipate dropped thinking blocks, token counts that leave those blocks out, and `404` responses on threads. I considered holding the ID back from these conversations and rejected the idea: the effects are the expected result of first sending a `passthrough` ID, and Anthropic's guidance is to send it regardless.